A prompt made up entirely of whitespace, such as a run of spaces, is refused by Claude Code. The problem lies in the input, so look at what was typed or passed in and give it real content. Claude Code words the rejection in one of two ways: `Blank prompt — the message was only whitespace, so nothing was sent to the model.` or the shorter `Error: Input contained only whitespace`.